Hana leads a data team at a furniture retailer. She'd like the merchandising staff to see a stock dashboard powered by her own Databricks login, but she hesitates. Could a viewer use her login to pull unrelated tables, or quietly rewrite a chart to fetch something else?

Live sharing, in beta in Claude Data, has bounds that address both questions. Claude Data writes a query for each chart in a dashboard, and live sharing lets colleagues in the organization see results from the sharer's connections. That access covers only the exact queries the dashboard needs. Those queries can't be changed unless an editor approves.

Hana still reviews each chart's query before sharing, since everyone she shares with will see those results even without their own Databricks access. She enables it from the **Sources** menu by selecting "Your access" beside each MCP connector.